**Decision Guide: Matching a WordPress Task to Build with WordPress**

Build with WordPress, a plugin for Claude, supports building themes, plugins, custom blocks and online stores for WordPress. The cases below pair a starting situation with the part of the plugin, or the example prompt from its marketplace listing, that fits.

**You have only an idea.** The plugin's guided site builder covers this case. It leads you from the idea to a working site.

**You need a new block.** Custom blocks are one of the things the plugin builds. The listing's example prompt is "I need a custom block that displays team member cards."

**You want to sell online.** The plugin has skills for WooCommerce and Jetpack, which let you add commerce, preview and deploy. A suggested opening is "Help me plan a WooCommerce store for my bakery."

**Your site's look needs to change.** The closest example prompt is "I want my site to feel more modern and clean."

**You suspect your site has problems.** The listing offers "Check my site for accessibility and performance issues" as a prompt to try.

The listing makes one claim about code quality that spans several of these cases. It says Claude writes clean, well-structured code whether the job is starting a brand new project, scaffolding a block plugin, adding commerce to a site or making changes to a theme.